The schema stub for Claude's text editor tool is a small object with two fields, `type` and `name`, that a developer must include when making Claude API requests that use the tool. Claude recognizes the stub and automatically expands it into the full text editor tool specification behind the scenes. The values depend on the model. In the Claude Academy course "Building with the Claude API", the stub for models whose names do not start with "claude-3" is:

```python
{
    "type": "text_editor_20250728",
    "name": "str_replace_based_edit_tool",
}
```